**Our nightly job runs `composer update`. Will it carry the PHP app onto Anthropic's SDK 1.0.0 by itself?**

I'm counting on it to handle the Claude API `2026-10-21` upgrade without anyone stepping in.

**Answer:** Don't count on it. By itself, `composer update` stays inside the version constraint your project already has. To upgrade the package to 1.0.0, run:

```bash
composer require "anthropic-ai/sdk"
```

Version 1.0.0 of `anthropic-ai/sdk` is the first PHP release whose requests use API version `2026-10-21`. Since the new API version has breaking changes, make this a deliberate change: include your code fixes, test against `2026-10-21`, and release everything together. PHP code calling Claude 4.6 or lower models on Amazon Bedrock should keep its present SDK version.